**Looking at a checkpoint for the first time. What is the bare number on line two, and what's around it?**

It is the tree size, written in decimal. A checkpoint from the Access Transparency transparency log (beta, Compliance API) is a signed note whose body opens with three lines, shown here with illustrative values:

```text
axt.anthropic.com/25f6429a-3293-49bf-afed-cb312911554b
1207
C6C4HzGRqDNlbu54LWCvpDX0NcB5DRTmLcjM4u5vWUI=
```

The first line is the origin, the fixed name of your organization's log. The second is the size, `1207` here. The third is the Merkle root hash in base64. Do not assume the body stops there, because further lines may come after the root hash. Skip the meaning of any you don't recognize, but leave them in the bytes you verify, since the signature covers them too.